An MCP task in Claude Code, meaning a long job run by a Model Context Protocol server itself, announces its end with a line in the transcript such as:

```text
MCP task <server task id> (<server>/<tool>) completed.
```

The line gives the server's ID for the task, followed by the server and tool names. Once it appears, ask Claude for the result. A subagent's call is handled differently: if that call becomes an MCP task in a terminal session, the subagent waits until the result is available.